A three-person team is building its own coding agent. Their users often write code that calls Claude, and the team would like the agent to be good at that without writing and maintaining the guidance themselves.

They can bundle the claude-api skill, which captures the details that make Claude API code work well. Any coding agent can bundle it to give its users expertise around the Claude API. The skill is open source at `anthropics/skills`. Anthropic's bundling guide walks through the setup in about 20 lines of CI (continuous integration), and Anthropic says the skill stays current automatically. The offer is aimed at anyone building a tool where developers write Claude API code.